**Which Linear issue field holds what**

A developer who needs the suggested git branch for a Linear issue reads `branchName`. The issue's text is available in two formats, Markdown in `description` and ProseMirror in `descriptionState`. A value from 0 to 4 is stored in `priority`. Links of the blocks, blockedBy, related and duplicate kinds are found under `relations`. All five fields belong to the `Issue` type of the Linear GraphQL API, as documented by the linear-api skill in claude-tag-plugins.

```graphql
issues(first: 50) { nodes { branchName priority description } }
```